**Q: I'm building an orchestrator on the Claude API that hands small jobs to subagents. Rough rule of thumb for `low`, `medium` and `high`?**

These are effort levels, which set how many tokens Claude spends. As a general guide:

- `low` is the most efficient, with significant token savings and some loss of capability. It suits simpler tasks that need the best speed and lowest cost, and subagents are a typical case.
- `medium` is balanced, with moderate token savings, for agentic tasks that weigh speed, cost and performance together.
- `high` spends as many tokens as the task needs for excellent results, for complex reasoning, difficult coding problems and agentic tasks.

When the recommendations for your specific model differ from this guide, the model's recommendations take priority.